`BetaConnector` is the object returned by the Claude API's Get Connector endpoint, `GET /v1/organizations/connectors/{connector_id}`. It represents a remote MCP server that the organization has added, and its JSON carries this type field:

```json
"type": "connector"
```

The object comes from the Connectors API, which is in beta and available to Claude Enterprise organizations only. Claude Platform (Claude Console) organizations and organizations with HIPAA readiness enabled do not have access to that API.